**Removing habits you don't want Claude to reproduce**

Real replies often carry habits their writer never noticed. A coffee roaster might close each answer to a review with a brewing tip, and if those answers become samples in a prompt, Claude may start giving tips to customers who didn't ask. On Claude Platform, prevent this while preparing the prompt's examples: lay the replies side by side, read them as a group, spot what recurs by accident, and delete it.